**`body=$(python3 gen.py) && ant ... <<<"$body"`, piece by piece**

This line sends a command's output as the request body of an `ant` CLI call to the Claude API. `body=$(...)` waits for the command and stores what it printed. `&&` keeps `ant` from running if the command fails. The here-string `<<<"$body"` (bash and zsh) puts the stored text on stdin, ready at startup. Because a here-string can place the body in a temp file, avoid this form when a required field holds a secret.

```sh
body=$(python3 gen.py) && ant beta:agents create <<<"$body"
```